When during the day do farmers use a crop-advice chatbot most? Its developer wants to schedule heavy background jobs away from the busy stretch, but daily totals hide the rhythm.

The usage endpoint of the legacy Usage and Cost API, `/v1/organizations/usage_report/messages`, has a granularity meant for daily patterns: `bucket_width=1h`, which aggregates usage into one-hour buckets. Its default limit is 24 buckets, enough for a single day. Its maximum limit is 168 buckets, which is seven days of hours, so a week of mornings and evenings can be compared.

Longer ranges are covered through pagination, by passing `next_page` as the `page` parameter until `has_more` is `false`. The developer needs a Claude Console organization and an Admin API credential. If this becomes a new integration, it should be built on the Usage and Cost Analytics API, which is in beta.